A senior advisor likes to read every word that reaches a prospective client under her name, and sometimes she prefers to send messages herself. Step 6 of the prospect-intake skill in Anthropic's Claude for Financial Advisors plugin allows either route, and the step is optional. If email is connected, Claude offers to send the compliance-reviewed version of the What-to-Expect Memo, the brief note telling a prospect what was received and what happens next. It drafts the subject and body and shows her the full draft before anything goes out. The skill permits sending only after her explicit approval, never automatically, and never the pre-compliance draft. If email isn't connected, or she would rather send it herself, Claude hands back the reviewed file, `what-to-expect-compliance-redraft.md`. The skill sums up its rule this way: "Claude drafts, the advisor decides."